A prepaid parking app has a Claude chatbot that answers from a searchable index of help content. Drivers keep asking how much credit they have left. The developer tried exporting balances into the index each night, but by afternoon the numbers are wrong.

The index is embedding-based Retrieval Augmented Generation (RAG), which fetches relevant material from vector representations. It is not sufficient for queries that depend on real-time information, such as account balances or policy details. Tool use is the approach for these.

With client-side tool use, the developer defines a tool with a `name`, a `description` and an `input_schema`, and passes it in the `tools` parameter. Claude returns a `tool_use` block to signal that the tool should run with the arguments it specifies. The application fetches the current balance and sends it back as a `tool_result` carrying the matching `tool_use_id`, and Claude answers from it.